The approval screen in the browser said yes, and Viktor, a QA lead at a company with mandatory single sign-on, is ready to call the setup finished. A teammate asks whether a successful approval proves that the daily error report will run.

It does not, according to the README of the Sentry triage quickstart for Claude Managed Agents in anthropics/claude-quickstarts. Testing against Sentry's own organization showed HTTP 403 on all calls after a successful OAuth consent. The token from that flow is bound to the approving user, and organizations with enforced SSO can reject it.

Viktor's company may respond differently, because the exact response depends on the organization's configuration. The README advises treating any SSO-enforced or policy-restricted org as potentially affected until a manual run proves otherwise. Viktor starts one with:

```bash
uv run python run_now.py
```